**Q: New to all this. I keep seeing "desktop extension" mentioned alongside Claude connectors. What is one, and when would I want it?**

A desktop extension is a local MCP (Model Context Protocol) server that runs on your own device inside Claude Desktop. It is packaged with MCPB, which stands for MCP Bundles, and can come as a `.mcpb` file. Use one when Claude needs local tools without an internet dependency, or when you want a custom integration with an internal tool. The alternative is a custom connector added by URL, which points Claude to a remote server and suits internet-hosted services and public APIs. Extensions install in the Claude desktop app when you're signed in to claude.ai.